**If I send one new tool when updating my Managed Agents session on Amazon Bedrock, does it get added to the tools already there?**

It doesn't. In the beta Update Session endpoint (`POST /anthropic/v1/sessions/{session_id}`), both `agent.tools` and `agent.mcp_servers` (the list of MCP servers) work by full replacement. Whatever array you send becomes the entire new list, so include every existing entry you want to keep along with the new one. An empty array or null clears a list, and leaving the field out preserves it. The session must not be running for these changes. This body clears the MCP servers and leaves the tools untouched:

```json
{
  "agent": {
    "mcp_servers": []
  }
}
```